A developer holding a valid resumption token on Claude Models on Google Cloud (Google managed) might plan to queue the follow-up request with other bulk work. That route is closed for Resumable Messages (beta): bulk-job requests on this platform have no way to send the token that continues a stopped turn. They also receive none when they stop, so a turn begun there yields nothing to resume with. The restriction covers any request that runs in a Google Cloud batch prediction job.